**Q: I'm an owner of our claude.ai organization. If I allow Claude Tag in Slack channels that have guests, it goes back to working exactly as it does everywhere else, right?**

Not quite. As an organization owner, you can allow it in Claude Tag settings under **Advanced** → **Allow Claude to work in channels with guests**. You choose whether Claude replies with only the channel's own setup or with full access.

That setting brings back replies, but it doesn't bring back workspace search. Claude can't search the Slack workspace from a channel that includes guests, even when it's allowed to respond there. If people need search, they have to remove the guests from the channel or move the conversation to a channel with no guests.